**`content` in a Claude Messages API response**

The `content` field of a Claude Messages API response (`POST /v1/messages`) holds the reply that the model generated. It is an array, and each element is a block, meaning a JSON object with its own `type`. The example response has a single text block with three keys: `citations`, `text` and `type`.

```json
"content": [
  {
    "citations": null,
    "text": "Hi! My name is Claude.",
    "type": "text"
  }
]
```

Here `type` is `"text"`, the words of the reply are in `text`, and `citations` is `null`.